**"Deleted" and "permanently removed": one event or two?**

*Possibly a silly question, but I'm drawing up a timeline for our EFS data in Google Cloud Storage, and I keep seeing both phrases. Are they just two names for the same moment?*

They're two separate steps. With Enterprise Frontier Safeguards (EFS, in beta), your Google Cloud Storage bucket's lifecycle rules handle each object of Sealed Safety Data, the prompts, responses, and model reasoning encrypted in Anthropic's format, in this order:

1. The rules delete the object after it's 28 days old.
2. The rules permanently remove it at least a day later.

On your timeline, mark the second step as "at least a day" after the first. That wording sets the shortest gap, so permanent removal can come later than one day.